# Questions and Answers on Inputs to the quote-build Skill

The quote-build skill, part of the Claude for Manufacturing plugin, produces make-to-order quotes with a visible cost basis. These answers cover what it depends on and how it is measured.

**Which skills feed it?**
It relies on `customer-inquiry-intake` and `data-consolidate`, which it treats as two independent inputs and not as a pipe running from one through the other. Its stated chain position is the final step of Chain 1, RFQ to quote.

**Can a job be quoted if no intake form was ever filled in?**
The request is handled as a minimal intake. The user's stated part and quantity are kept, and every other field is set to null and entered on the missing register. The skill builds on the best available basis and labels it. A placeholder rate that has been recorded counts as a set rate.

**How is material priced without purchase-order history?**
The price is taken from a current supplier quote or from a figure that someone supplies. In either case the date of that price is given.

**Does an empty quote history mean that the customer is new?**
The skill does not draw that conclusion. Claude is instructed to state that there is no precedent for the customer and to avoid reading the absence of prior quotes as a new relationship.

**What metrics does the skill name?**
It lists quote turnaround, hit rate and the unbid book.